After a brainstorming session, an engineering lead sends counsel a long, unsorted list of everything that might go wrong with a new feature. Counsel needs something a decision-maker can use.

The `feature-risk-assessment` skill in Anthropic's Product Counsel plugin (`product-legal`, in the `claude-for-legal` repository) tells Claude to aim for 2-5 distinct risks, "not 15." Each risk gets a heading in the form `### Risk [N]: [Short name]` and seven fields:

- **Scenario:** what would have to happen for this to go wrong
- **Who gets hurt:** users, the company or a third party, named specifically
- **How likely**
- **How bad if it happens**
- **Existing mitigations:** what already reduces likelihood or impact
- **Gap:** what's missing, if anything
- **Residual risk:** whether the risk left after existing mitigations is acceptable or needs more